`transcripts_storage` is a field in the Claude Admin API request that attaches a customer's bucket to a linked workspace (a workspace tied to one customer's user profile) for Enterprise Frontier Safeguards (EFS). Set it to the same bucket as `safeguards_storage`. The Java and PHP SDKs name the pair `transcriptsStorage` and `safeguardsStorage`, and the C# and Go SDKs name it `TranscriptsStorage` and `SafeguardsStorage`.